Per-model failure classification is required in a `/claude-api hillclimb` report whenever the loop compared models, and it comes before any gap is quoted. A failure mode that only one model triggers, such as a tool-calling convention that the eval harness (the code running the eval) rejects from that model, is a harness bug confounding the comparison. It is not a capability difference. The report states the gap twice: once with those attempts included and once without them.